# Spot the Bug: Three Puzzles From a Claude Tool Loop in Python

Each puzzle comes from a hand-written loop on the Claude API with thinking on. `content` is the assistant's list of blocks, held as dictionaries.

**Puzzle 1**

```python
kept = [b for b in content if b["type"] in ("thinking", "tool_use")]
```

*Answer:* The filter discards `redacted_thinking` blocks while keeping `thinking`. The turn is now incomplete, and a 400 error can follow.

**Puzzle 2**

```python
for b in content:
    if b["type"] == "thinking" and b["thinking"] == "":
        b["thinking"] = "(no text)"
```

*Answer:* This edits thinking blocks. Editing them, reordering them, or removing only some blocks of a run returns a 400 error. A block such as `{"type": "thinking", "thinking": "", "signature": "EqMBCkYICxIM..."}` goes back as is, empty text and signature included.

**Puzzle 3.** The loop sends blocks correctly, but uses a different `thinking` setting on the request that carries the tool result.

*Answer:* No error appears, which hides the bug. That request is served with thinking off, the API can strip thinking blocks that would make the turn invalid, and cached messages miss. One turn uses one setting, so the switch must wait until the loop ends.

**The repaired message list**

```python
messages = [
    {"role": "user", "content": "What's the weather in Paris?"},
    {"role": "assistant", "content": content},
    {"role": "user", "content": [{
        "type": "tool_result",
        "tool_use_id": "toolu_01CswdEQBMshySk6Y9DFKrfq",
        "content": "20°C, sunny",
    }]},
]
```

The `tool_use_id` matches the `id` of the `get_weather` call in `content`. Claude is resuming the same response, so it needs that message complete and in order. The tool runner does this resending for you.